# How to send a Zoom chatbot card with buttons

These steps follow the Chatbot API quick start in `build-zoom-team-chat-app`, the Team Chat skill of the partner-built Zoom plugin for Claude.

**Step 1: Get a bot token.** Join the app's client ID and client secret with a colon, base64-encode the result, and send it as Basic authorization to Zoom's token URL with the `client_credentials` grant. The token comes back in `access_token`.

```javascript
async function getChatbotToken() {
  const credentials = Buffer.from(
    `${CLIENT_ID}:${CLIENT_SECRET}`
  ).toString('base64');

  const response = await fetch('https://zoom.us/oauth/token', {
    method: 'POST',
    headers: {
      'Authorization': `Basic ${credentials}`,
      'Content-Type': 'application/x-www-form-urlencoded'
    },
    body: 'grant_type=client_credentials'
  });

  return (await response.json()).access_token;
}
```

**Step 2: Address the message.** Set `robot_jid` to the bot's JID (its identifier) from `ZOOM_BOT_JID`. Take the recipient and account from the incoming webhook payload.

**Step 3: Build `content`.** It has a `head` with `text` and a nested `sub_head`, plus a `body` array in which each entry declares a `type`: `message` for plain text, `fields` for key-value pairs, `actions` for buttons.

```javascript
const accessToken = await getChatbotToken();

const response = await fetch('https://api.zoom.us/v2/im/chat/messages', {
  method: 'POST',
  headers: {
    'Authorization': `Bearer ${accessToken}`,
    'Content-Type': 'application/json'
  },
  body: JSON.stringify({
    robot_jid: process.env.ZOOM_BOT_JID,
    to_jid: payload.toJid,
    account_id: payload.accountId,
    content: {
      head: { text: 'Build Notification', sub_head: { text: 'CI/CD Pipeline' } },
      body: [
        { type: 'message', text: 'Deployment successful!' },
        { type: 'fields', items: [{ key: 'Branch', value: 'main' }] },
        { type: 'actions', items: [
          { text: 'View Logs', value: 'view_logs', style: 'Primary' },
          { text: 'Dismiss', value: 'dismiss', style: 'Default' }
        ] }
      ]
    }
  })
});
```

**Step 4: Pick button styles.** Every button item carries `text`, `value` and `style`. The skill names three styles, Primary, Danger and Default, and the card above uses the first and the last.

The token request uses Basic authorization and a form-encoded body, while the message request uses Bearer authorization and JSON.